`ant auth login` signs a user in through the `ant` CLI, and that sign-in is the preferred credential for running the Anthropic Terraform provider (`anthropics/anthropic`, in beta) at a terminal against the Claude API.

```bash
ant auth login
```

Pipelines have their own preferred credential, a Workload Identity Federation profile. An API key comes last and is meant only for cases in which neither the login nor a federation profile works.